**Workload identity page: two tabs for tunnel setup**

The Workload identity page of the Claude Console, at `platform.claude.com/keys/workload-identity`, holds the federation objects behind programmatic access for MCP tunnels (research preview on Claude Platform). Its **Issuers** tab is where you register an OIDC issuer if your organization has none for the identity provider your tunnel stack uses. Its **Rules** tab shows the federation rule ID (`fdrl_...`) that a programmatic deployment needs. You look there because a rule exists at the organization level and is not stored on the tunnel.